Kwame needs to add split payments to a ride-sharing app, a change that touches fares, receipts and refunds. His first try was a single message asking Claude Code to build it all, and he found himself reviewing code before anyone had agreed on an approach.

The planning-first workflow in Claude Code works well for complex features like this one. It has three steps:

1. **Feed Claude context.** Kwame finds the files relevant to the feature, such as the fare, receipt and refund code, and asks Claude to read them.
2. **Have Claude plan a solution.** He describes what he wants built and specifically asks Claude not to write code yet.
3. **Ask Claude to implement it.** Once the plan is solid, he requests the code.

In the third step, Claude writes the code based on the context and planning that it has already completed.